**Autocomplete shows nothing called "MCPConnector" in the beta constants**

*I typed `anthropic.AnthropicBetaMCPConn` in my editor hoping for the MCP connector's beta value and got no suggestions. Am I on the wrong track with the Anthropic Go SDK?*

The constant's name says "MCPClient" rather than "connector". Look for `anthropic.AnthropicBetaMCPClient2025_11_20`. It goes in the `Betas` field of `anthropic.BetaMessageNewParams`, and that field is a slice of type `[]anthropic.AnthropicBeta`:

```go
params := anthropic.BetaMessageNewParams{
    Model:     "claude-opus-5-6",
    MaxTokens: 16000,
    Betas:     []anthropic.AnthropicBeta{anthropic.AnthropicBetaMCPClient2025_11_20},
    // MCPServers, Tools, Messages
}
```

The MCP connector, the Claude API feature that gives Claude the tools of a remote MCP server, is in beta, so send these params through `client.Beta.Messages.New`. The same request also needs `MCPServers` and a `BetaMCPToolsetParam` tool naming that server.